Realized Gains & Losses (`EXTENDED_RAW_TRANSACTIONS`) is a TRES Finance report with four tabs: Summary Per Year, Summary Per Asset, Summary per Tx Activity and raw_data. Summary per Tx Activity breaks results down by classification, such as trade, transfer or fee. For raw_data, the tres-report-analyzer playbook for Claude Code has Claude report the transaction count and date range, the largest single transaction by fiat value, total realized gains versus losses, and how many transactions lack cost basis data or are unclassified.